Two IDs sit in a spreadsheet at a public-transit app maker, one starting with `apr_` and one with `capp_`. A new hire building a command-line tool for editing and removing Claude's host rules can't tell which goes where.

In the Claude Tag API (beta, for Claude Enterprise organizations only), `apr_` identifies a domain entry, which allows or blocks hosts, and `capp_` identifies the Bundle that holds it. The Python SDK's `update` and `delete` methods take the entry ID as the first positional argument and the Bundle ID as the `bundle_id` keyword. `update` also takes `match`, holding the fields to change.

```python
client = anthropic.Anthropic()

client.beta.organization.claude_tag.bundles.domains.update(
    "apr_01Tk7mWb4XcQ9dF2yLs8Vn3e",
    bundle_id="capp_011CZkZjLP1cWxj5EtMmdgbq",
    match={"methods": ["GET", "HEAD", "OPTIONS", "POST"]},
)

client.beta.organization.claude_tag.bundles.domains.delete(
    "apr_01Tk7mWb4XcQ9dF2yLs8Vn3e",
    bundle_id="capp_011CZkZjLP1cWxj5EtMmdgbq",
)
```

Both calls need an Enterprise Admin API key with `write:claude_tag`. Deleting an allow or block entry can widen Claude's access.